**How can a tool built on screenshots qualify for ZDR?**

*Just curious. Claude's computer use tool produces piles of images, so I'd guessed it was excluded from zero data retention.*

It is eligible for zero data retention (ZDR), with restrictions that apply to Covered Models. The reason is where the tool runs. Computer use is a client-side tool: your application performs the clicks and keystrokes, and the screenshots and files from a session are captured and stored in your environment, not by Anthropic.

Anthropic does process screenshot images and action requests in real time as part of each Messages API call, and its API data retention terms govern those requests. Where and how the session data itself is stored is up to your application.